**Encrypting a Workspace's stored data with your own key**

An organization with customer-managed encryption keys (CMEK) enabled can have a Claude API Workspace's stored data encrypted with a key it manages. The key configuration is first created through the External Keys API, and its ID is then given to the Workspace. The choice is permanent, because once a key is attached, detaching it or swapping in another one is not possible. In a request to `POST /v1/organizations/workspaces`, the ID goes in the optional, write-once `external_key_id` field.

```json
{"name": "Production", "external_key_id": "ekey_01SDCCSbTxrXDpWc1phhtcfK"}
```